`agent`, on a Claude Managed Agents (beta) `SessionThread`, records which agent runs that thread. The usual shape is a resolved snapshot of the agent config, with `id`, `name`, `model`, `system`, `tools`, `skills`, `mcp_servers` and `version`. Threads of an advisor, which the agent consults mid-turn, get a two-field shape instead:

```
{"type": "advisor", "model": ...}
```

Agents defined by a workflow or by the coordinator get the `inline` form. It is the session agent's config minus `id`, `version` and `multiagent`, with the defined agent's own `name`, `description` and `system`.